**Q: Claude Tag won't answer in one of our Slack channels: "This channel is shared across multiple workspaces, and Claude can't verify whether it includes guests, so Claude can't respond here." So shared channels are just blocked?**

Not exactly. Despite the wording, this message comes from the guest check, not from workspace sharing. Before replying, Claude Tag (Claude in Slack) checks a channel for guest accounts. You see this refusal when two things are true: **How should Claude work in channels with guests** is set to **Restrict**, the default, for the scope covering that channel, and Claude can't verify the channel's membership. The most common reason verification fails is that the channel is shared across a Slack Enterprise Grid organization. Unable to rule out guests, Claude declines.